The self-hosted console is the browser interface of a self-hosted Claude Managed Agents server. The server delivers it as a webpage from the very address where its API answers. From that page, people create agents and run sessions, and they manage environments, credential vaults, memory stores, and skills. None of this work calls for an SDK or a CLI.